The command palette in Claude Desktop opens with `⌘K`, or with `Ctrl+K` on Windows and Linux. Version 1.19367.0 (2026-07-07) added two actions to it: archiving and deleting. They work directly on whatever is current, whether that is a chat, a project, a task, or a coding session.